**Q: For Claude in Slack disconnect events, I treat any `slack_team_id` starting with "E" as an Enterprise Grid org. That's safe, right?**

No, that check will misclassify some records. Legacy Slack workspaces exist whose team ids begin with E, so the prefix can't tell a workspace from a Grid organization. In the `slack_workspace_claim_revoked` activity returned by the Claude Compliance API (`GET /v1/compliance/activities`), `slack_team_id` holds a Slack team id when `scope` is `workspace` and an Enterprise Grid org id when `scope` is `enterprise_grid`. Branch on `scope` and never on the prefix, as in this plain Python run on one parsed activity:

```python
scope = activity.get("scope")
if scope == "enterprise_grid":
    grid_org_id = activity["slack_team_id"]
elif scope == "workspace":
    team_id = activity["slack_team_id"]
```

The `scope` field is optional and nullable, which is why the example reads it with `.get()`.